The "display value not accepted" error on the Claude API is a 400 `invalid_request_error` with this text, where `{type}` stands for the thinking type in the request:

```text
thinking.{type}.display: Input should be 'summarized', 'omitted'
```

It has two causes. Either the API doesn't know the `display` value, or the value is `"updates"` and the `thinking-display-updates-2026-08-18` beta is missing. Send `"summarized"` or `"omitted"`, or add the beta if you want progress updates.